The cold-start-interview skill of the commercial-legal plugin (anthropics/claude-for-legal) caps how much Claude asks in one turn of the setup interview. Its limit of 2-3 questions means 2-3 answerable prompts, and subparts are counted, so a single question with 5 subparts is 5 questions. The skill's test is whether the user can answer without scrolling; questions that don't fit on one screen are too many. Where possible it prefers structured tap-through questions, which require neither scrolling nor typing.